An organization on the Vertex AI direct path can place its own gateway or proxy between the Claude for M365 add-in and Google Cloud Vertex AI. The IT team allowlists the gateway's URL and keeps `accounts.google.com` and `oauth2.googleapis.com` open, because Google sign-in continues to use them. Calls to `aiplatform.googleapis.com` and `<region>-aiplatform.googleapis.com` do not occur on connections made while the gateway is configured. The setting that names the gateway is `gcp_base_url`.